**Outbound URLs and personalisation in a Claude plugin**

Outbound URLs appear in the names of two tools offered by a Claude marketplace plugin, `generate_outbound_urls_from_csv` and `generate_outbound_url`. A third tool, `enable_outbound_personalisation`, is named for outbound personalisation. Together the three form the outbound tools of Productised, the plugin whose listing carries the tagline "AI-Powered Inbound for Claude".